A live-chat widget for a furniture store should show a typing indicator while Claude replies and remove it at the end. The developer currently hides it after a few seconds of silence, which is only a guess.

A Claude Messages API stream, enabled with `"stream": true` and delivered as server-sent events, follows a defined order:

1. `message_start` contains a `Message` object whose `content` is empty.
2. A series of content blocks follows, each with its own start, delta and stop events.
3. One or more `message_delta` events indicate top-level changes to the final `Message` object.
4. A final `message_stop` event closes the sequence.

The widget can show the indicator on `message_start` and hide it on `message_stop`. It shouldn't treat `message_delta` as the end, since there can be more than one. Error events can also appear in a stream and need their own handling.